**Design note: embeddings and context for a Claude RAG pipeline**

*Scope.* This note records three points for a retrieval augmented generation (RAG) system, in which Claude answers domain-specific questions using material retrieved from a knowledge base. The points reflect the evaluation in the Claude Cookbook guide "Retrieval augmented generation" of July 2, 2024, whose basic pipeline paired an in-memory vector database with embeddings from Voyage AI.

*Vendor.* Voyage AI is separate from Anthropic, so design documents should not write "Anthropic's Voyage AI". The setup reflects the split: it installs both the `anthropic` and `voyageai` Python libraries and needs one API key from each company.

*Model claims.* Two claims about Voyage AI's voyage-code-2 model were on record in July 2024. One was a performance improvement of 17%. The other was state-of-the-art results on general-purpose corpora. A summary of the model should carry both, along with the date.

*Labeling input.* An `input_type` argument can be passed to state which kind of text is being supplied. Its two values are "query" and "document".

*Context window.* The size of a model's context window affects how well it can use what retrieval finds. With a larger window, the model can incorporate more of the retrieved information, and the generated output improves in quality as a result. Window size therefore belongs in the design alongside the embedding choices.